Practical skills are one part of what helps a person work with AI systems, and Claude Academy lists three more parts alongside them: knowledge, insights and values. Developing all four is what the course "AI Fluency: Framework & Foundations" means by AI Fluency, so the term covers a person's values as well as hands-on ability.